Whose session is this, who started it, and which project holds it? A transcript response from the Claude Enterprise Compliance API can't answer with an email address, a starter or a project ID, because its `session` metadata envelope blanks these fields for all remote (cloud) sessions:

```json
{
  "user": {
    "id": "user_01WxYzAbCdEfGhJkMnPqRsTu",
    "email_address": null
  },
  "started_by_user": null,
  "claude_project_id": null
}
```

The envelope's `scheduled_task_id` is unaffected and agrees with the listing. For the three blanked values, query the remote session list endpoint at `/v1/compliance/apps/sessions/remote`.